**Reasoning lost to a model change is not a bug to fix**

A thinking block from Claude Fable 5.2, or any Claude model with preserved thinking, records the model that produced it. If the app routes the conversation to a model unable to read that block, the reasoning is lost even though no history was edited. The outcome is expected and unbilled, and no test so far has seen it cause a 400. A report should state the loss in its own count and keep it out of the `prefix_binding_mismatch` total that measures harness edits. The response labels it `model_binding_mismatch`.